**A walk through the asset-comps map template, top to bottom**

When `current_phase == "synthesis"`, the asset-comps skill in Anthropic's GitHub repository anthropics/life-sciences enters Phase 3 and has Claude organize its research findings into a competitive map around one drug, called the subject asset. The template starts like this:

```markdown
# [Asset Name] ([Company]): [Stage] [Mechanism] for [Indication]

**As of**: [`researched_on` from findings.json]. A research aid built from the cited sources. It isn't investment, medical or regulatory advice. [If the indication was assumed and not given, say so here.]
```

The date is copied from the findings file, and any assumption about the indication is disclosed before the analysis begins.

First comes the opening pair. Bottom line says what the landscape means for the subject asset, and "Main rivals against [Asset Name]" sets the chief competitors beside it. From there on the map is a fact-dense reference document written to be read through.

Standard of Care Context follows, and then the category sections, with headings such as "First-Line Therapies" or "EGFR-mutant". Adjacent Mechanisms covers different targets that compete for the same patients. Pipeline and Withdrawn/Failed come next.

Competitive Dynamics looks ahead, with a short paragraph under each of three labels. **Temporal projection** asks what the landscape will look like at the subject asset's likely launch. **Combination threats** covers multi-target approaches that could change the competitive calculus. **Emerging threats** covers novel modalities or approaches.

Gaps and then Sources end the document.